A travel startup lowered a setting to make its itinerary assistant quicker on Claude Sonnet 5. Replies now arrive fast and cover just what the traveler asked. On a trip with several connections and competing constraints, though, the plan looks hastily reasoned.

Both effects trace to the effort parameter, which trades intelligence for speed and cost. Claude Sonnet 5 follows effort levels strictly, most of all at the low end. At `low` and `medium` it limits its work to the request as given and does not go beyond it. That behavior benefits latency and cost.

The drawback appears when `low` meets a moderately complex task, where there is some risk of under-thinking. The multi-connection trip is such a case. When reasoning on a complex problem looks shallow, the fix is to raise effort to `high` or `xhigh`, keeping `low` for short, scoped requests.